**Where tool calls and results travel in each Claude product**

An application that receives Claude's tool calls as events is working with Managed Agents: the event is named `agent.custom_tool_use`, and it concerns a tool declared on the agent with `type` `"custom"`. An application that instead puts its definitions in the request and hands output back in blocks is using the Messages API. There, the definitions go in `tools` and the blocks carrying the output are called `tool_result`.